In a store that mixes Open Cybersecurity Schema Framework (OCSF) events from many vendors, you can pick out those mapped from Anthropic Compliance API Security posture activities by two constants that the OCSF 1.6.0 mapping sets: `metadata.product.vendor_name` is `Anthropic` and `metadata.product.name` is `Compliance API`. To narrow further to one activity type, such as `org_security_control_attestation_updated`, match on the attribute that holds the activity's unchanged `type`, which is `metadata.event_code`.